**A follow-up message adds to the count already in progress**

Usage against per-turn limits keeps accumulating when the agent reads a follow-up message while a script remains open. The follow-up extends the work in progress and starts no new count. Counting carries on across further messages until every script has closed or a stop intervenes. The unit being measured is the turn, which in a Claude Managed Agents session with async tools (beta) can take in several messages.